Lab technicians at a veterinary clinic chain upload scanned test results into Claude, and the clinic's developer wants the company's own server to approve those files, the same way it already approves prompts. The clinic is a Claude Enterprise organization, so Inference hooks fit: they send what an organization chooses to check to its AI security server and hold each item for an allow or deny verdict before Claude processes it. By default, that covers prompts and tool calls.

Uploaded files are covered by file checks, a part of Inference hooks that is in beta. The switch for it carries that label too: the setup step is named **Turn on file checks (beta)**. Configuring it needs the `organization:manage` permission, held only by the Owner and Primary owner roles. Failed file checks count toward the same circuit breaker as prompt and tool call failures, and a trip stops checks of every kind.